The developer enablement lead at a retailer announced Claude Code to every engineering team last quarter, and she cannot tell how far it has spread. Some teams talk about it daily, while others have said nothing. Measuring AI adoption across an organization is one of the topics in the on-demand webinar "How to control costs and show ROI for Claude Code on Google Cloud." The measures it covers include active developers, session counts, and how teams are using skills and plugins. Active developers would tell her how many people use the tool, session counts would show how much they use it, and the view of skills and plugins would show what teams use in their work with it.